**stop-hook.sh in the ralph-loop plugin**

`stop-hook.sh` is the hook script of the ralph-loop plugin for Claude Code. As the plugin-settings skill in the plugin-dev toolkit (anthropics/claude-plugins-official) describes it, the script first checks whether `.claude/ralph-loop.local.md` exists and exits quickly if it doesn't, since the loop is then not active. When the file is present, the hook reads the iteration count and `max_iterations`, extracts `completion_promise` for loop termination, and reads the file's body as the prompt to feed back. It also updates the iteration count on each loop.